A freight company runs Claude through AWS and has two internal apps, one for route planning and one for invoicing. Each app has its own uploaded instructions and scripts, and the developer wants the invoicing service kept out of the routing team's set.

On Claude Platform on AWS, workspaces combined with IAM policies fit this need. The uploads are custom Agent Skills (folders of instructions, scripts and resources for Claude), and a workspace is their isolation boundary. On this platform, the cloud provider's IAM decides who can access a workspace, and an IAM policy can name one specific workspace to grant or deny access to it. The developer places each app's Skills in its own workspace, then writes a policy for the invoicing service that names the invoicing workspace to grant access and names the routing workspace to deny it.